Each morning a sales manager taps through email, calendar and team messages while trying to get dressed, and would prefer to ask about them aloud. Claude's voice mode can use web search and the tools a person has connected, such as Gmail, Google Calendar, Google Docs, and Slack. The manager can ask Claude to catch up on email, check the calendar before a meeting, or summarize a thread without leaving the spoken conversation. Connected tools behave as they do in text chat and follow the rules of the plan: the Free plan allows one connected tool, and paid plans allow more, so covering Gmail, Google Calendar and Slack together takes a paid plan. Not every result can be shown on screen in voice mode, and using several tools at once can add a short delay.